**Q: Which stored messages does the customer actually see in Anthropic's Streamlit support app for Claude? All of them?**

Not all. This Python loop applies two filters to the history:

```python
for message in st.session_state.messages[2:]:
    # ignore tool use blocks
    if isinstance(message["content"], str):
        with st.chat_message(message["role"]):
            st.markdown(message["content"])
```

The slice `[2:]` skips the first two entries, which are the task instructions and the `"Understood"` acknowledgment. The `isinstance(message["content"], str)` test ignores tool use blocks, because the bot stores tool calls and tool results as lists of content blocks rather than strings. Whatever passes both filters is drawn with `st.markdown` inside an `st.chat_message` for that message's role.